Staffing three new Claude Platform workspaces with the same engineer takes three separate additions when that engineer's organization role is user or developer, since those members are added to each workspace by hand. For each addition, the assignable workspace roles are Workspace User, Workspace Limited Developer, Workspace Developer and Workspace Admin. Organization admins and billing members, by contrast, get their workspace access automatically.